**Four assumptions that scheduled deployments break**

Developers coming to scheduled deployments in Claude Managed Agents (beta, `managed-agents-2026-04-01`), which start an agent session on a recurring cron schedule, often bring these beliefs with them.

*"The timestamps in `upcoming_runs_at` are the start times."* They reflect the configured schedule exactly, but execution is jittered to distribute load. The jitter can reach 15% of the interval between runs, with a 5-second floor and a 9-minute cap. An hourly deployment may fire as much as 9 minutes after the listed time, so a downstream deadline should not rest on that timestamp.

*"A daily schedule fires once per day."* That can fail on daylight saving transition days. A local time that the clocks jump over in spring, such as 2 AM, is skipped. A local time that happens twice in the fall triggers two firings. Where a missed or duplicate execution is unacceptable, put the schedule in UTC or outside the 1-3 AM local window.

*"The budget has to be right at creation."* A deployment's `budget` follows different update rules from a session's. It is accepted on create and on update. Sending `budget: null` in an update clears it, and a cleared budget can be added again later, so removal is not a one-way door.

*"Deployments are unlimited."* An organization can hold at most 1000 scheduled deployments. Going beyond that number means contacting Anthropic support.